**The fraud check as a non-promptable offering**

A fraud check built on Claude is non-promptable because it limits both the instructions and the output: people make a purchase and see only "approved" or "declined." That classification widens its reach. Offered with Enterprise Frontier Safeguards (EFS) on Claude Platform, the fraud check could serve end customers (your own customers) who aren't eligible for EFS. A coding assistant, which is promptable because its instructions and output are open-ended, could serve only eligible end customers with EFS.